Older code that talks to the Claude Files API and parses the beta response format goes on working until you decide to change it. Migration is a choice, and its timing is yours. The Files API is out of beta, so new requests need no beta header at all. What keeps an old integration on its familiar shapes is the `files-api-2025-04-14` value in its `anthropic-beta` header, and removing that value switches those requests to the current shapes.